Say you want Claude Code's sandboxed commands kept out of `~/Notes` and unable to write to `~/Reports` until you approve each one. A plain string handles the first folder, and an object with `"access": "write"` handles the second. Both go in the `sandbox.filesystem.ask` array of your user settings, on Claude Code v2.1.354 or later: `{"sandbox": {"filesystem": {"ask": ["~/Notes", { "path": "~/Reports", "access": "write", "yesLasts": "session" }]}}}`.